**Is `thinking: {type: "adaptive"}` a no-op on Sonnet 5.6?**

*Reviewing a PR: two TypeScript calls to Claude Sonnet 5.6, one with that line and one without. Do they behave differently?*

They behave the same. Adaptive thinking is the Claude API default on Opus 5+ and Sonnet 5+, so a request to those models with no `thinking` field acts like one that sends `thinking: {type: "adaptive"}`. That equivalence covers those two ranges, so keep the explicit line in code that also targets models such as Opus 4.6 or Sonnet 4.6. The object also matters when you want to see thinking summaries: write `thinking: { type: "adaptive", display: "summarized" }`, because on Claude Sonnet 5.6 the default display is omitted and the thinking text comes through empty.